Kenji is setting up a video bot project on a fresh Linux machine. He sees that the build links several graphical toolkit libraries he doesn't have, and his first instinct is to fetch them from the package manager.

That is the wrong move for the Zoom Video SDK for Linux. The SDK requires Qt5 libraries, but they are bundled with it, and the Zoom plugin's `video-sdk/linux` skill in Anthropic's knowledge-work-plugins repository says not to install system Qt5. The skill marks the setup as critical: copy the libraries from the SDK samples' `qt_libs/Qt/lib/` into the project's `lib/zoom_video_sdk`, then create a symlink for each one.

```bash
cd lib/zoom_video_sdk
ln -sf libQt5Core.so.5 libQt5Core.so
ln -sf libQt5Gui.so.5 libQt5Gui.so
# ... repeat for all Qt5 libs
```

Kenji still has to repeat the command for `libQt5Network.so.5`, `libQt5Qml.so.5` and `libQt5Quick.so.5`.